# Skills and subagents in Claude Code

Claude Code has two extensions that are easy to confuse because both help with specialized work. A skill is content: reusable instructions, knowledge, or workflows that can be loaded into any context. A subagent is a worker. It has a context of its own, runs apart from the main conversation, and hands back only a summary. Skills therefore suit reference material and invocable workflows, while subagents suit tasks that read many files, work done in parallel, and specialized roles.

The two also spend context differently. Loading a skill adds its content to the main context window. A subagent works in a separate window with its own input and output tokens.

Skills themselves come in two kinds. A reference skill supplies knowledge that Claude draws on throughout the session, an API style guide being the typical case. An action skill tells Claude to do a specific thing, as `/deploy` does when it runs a deployment workflow.

Choosing one feature does not rule out the other, and they can be joined from either side:

| Starting point | Setting | Effect |
| - | - | - |
| Subagent | `skills:` field | The subagent preloads the specific skills listed |
| Skill | `context: fork` | The skill runs in an isolated context |

A custom subagent can also carry its own instructions. A team could define a reviewer subagent with its own directions and preload the API style guide skill into it, so that the same guide serves both the main conversation and the isolated worker.